The progress spinner in an escape room's puzzle-maintenance panel disappears too early. Staff ask Claude to repair a script, the first reply arrives, the panel shows "finished", and the file on disk still has the bug.

When Claude's text editor tool is used through the Messages API, the response field `stop_reason` tells the application whose move comes next. A sample repair with `claude-opus-5-6` shows two values:

- `"tool_use"` came with a `str_replace` request. The application had to make that replacement and send back a `tool_result`.
- `"end_turn"` came with the last message, which held only text explaining the fix.

The panel should keep spinning on the first value, run the requested command, report the outcome in a new request and read the next response. It can show "finished", along with Claude's explanation, once `"end_turn"` arrives.